Before turning on automated session reviews, a developer at a museum audio-guide company tries a rough estimate. She multiplies expected volume by the rates of the model that her tour-writing agents use, then wonders whether that is the right model to price at all.

In self-hosted Claude Managed Agents, these reviews are done by risk detection, and each review calls Claude Haiku 5.5. That is the model to put in the estimate. Claude Haiku 5.5's rates on the Claude API are listed on the Model pricing page, so she should take the numbers from there if she wants Claude API rates. One condition matters for the final bill: the calls go through her server's inference provider, and that provider is the party that charges for them.